**After its first year with Claude, where did N26 say it would focus next?**

The bank named three areas in Anthropic's customer story. The first was scaling the automations it already had. The second was tackling more intricate customer interactions, using advanced models and agentic capabilities to enhance customer journeys. The third was growth and engagement initiatives, which included rapid onboarding of new products and features along with personalized, contextual insights for customers. All three were presented as N26's forward-looking priorities, separate from the results it had already reported.